After a month of tuning, a freight company's route-planning agent still loses the thread on multi-day, multi-depot plans. The developer has already raised effort, the per-request setting that trades cost for intelligence, on the newest Claude Opus model, and the evals remain below target. She is about to paste in the ID of a bigger model.

Her case fits Claude Fable 5.2, the frontier model. It is intended for demanding reasoning and long-horizon agentic work, and for situations where evals on the newest Claude Opus model at higher effort still fall short.

One check comes first. Some models on Claude Platform have data retention requirements, and Claude Fable 5.2 is among them, so she should look up those requirements before sending it any request. Then she can rerun her evals and compare cost per completed plan against the Opus results.